Fixing a bug with Claude Code often takes little instruction. When CI is red, "go fix the failing CI tests" is enough, and you can leave the method to Claude. When a distributed system misbehaves, direct Claude to the docker logs; the Claude Code team finds it surprisingly capable at this. And when the report lives in a Slack thread, turn on the Slack MCP, paste the thread in, and type the single word "fix".